A public library's cataloguing tool has a lead agent that passes cover scans to a helper agent. The developer granted the helper's IAM role the permissions that its work needs and gave the lead agent's role fewer. When the two run together, the helper behaves as if its grants didn't exist.

That follows from how Claude Managed Agents on Amazon Bedrock (beta) picks a role. Each agent names an IAM role in `execution_identity`. A session runs as that role by default, and a session that names another role runs as the one it names. The lead agent here is a coordinator and the helper is a subagent. Inside a coordinator's session, a subagent runs as the session's role, and the role on the subagent's own agent definition is not used.

The fix is to give the needed permissions to the coordinator's role, or to have the session name a role that holds them.